To find out which releases of scvi-tools, scanpy, anndata and torch are present in a Python environment, import all four and print their version strings. The scvi-tools package is imported as `scvi`, and scanpy is given the short name `sc`. Anthropic's bio-research plugin includes this check in its scvi-tools troubleshooting guide, and it reads `scvi.__version__`, `sc.__version__`, `anndata.__version__` and `torch.__version__`.

```python
import scvi
import scanpy as sc
import anndata
import torch

print(f"scvi-tools: {scvi.__version__}")
print(f"scanpy: {sc.__version__}")
print(f"anndata: {anndata.__version__}")
print(f"torch: {torch.__version__}")
```